Anthropic's post "Anthropic's approach to teaching and learning AI," dated August 20, 2026, closed with a statement about where Claude Academy is headed. Claude Academy is Anthropic's collection of courses, tutorials and use cases for learning to use AI. The company wrote that it believes "Claude can be a tremendous learning partner" and that it has "big plans to fully realize that vision inside Claude Academy." It qualified the ambition in the same sentence by saying that a lot of work was still ahead.